**Classification is per offering**

The label promptable or non-promptable attaches to each offering individually when you provide Enterprise Frontier Safeguards (EFS) on Claude to your own customers, called end customers. One product can therefore contain both kinds. For a given offering, the classification settles two things. The first is which end customers you can serve with EFS. The second is how many user profiles you need for that offering.